**`BetaExternalStorage` object**

`BetaExternalStorage` is the object that represents External Storage in the Claude API, and its `type` field is `"external_storage"`. It describes a storage bucket held in the organization's own cloud account. Anthropic writes inference data to that bucket from each Workspace the storage is attached to. The beta method Create External Storage (`POST /v1/organizations/external_storage`, header `anthropic-beta: efs-2026-10-01`) returns this object.